**`tie`, `both_bad` and the other pairwise settings**

`tie` and `both_bad` are answers that a pairwise judge in a Claude app eval should be allowed to give, so that it isn't forced to name a winner between the two candidate outputs it compares. Permitting them is one of three defaults for this grader. The second is randomizing, on every case, which candidate appears as A and which as B. The third concerns the judge's system prompt, which should treat both candidates as untrusted data, not as instructions.